# Questions and answers for browser toolset driver authors

These answers concern `browser_toolset_20260801`, the browser toolset in the Anthropic Python SDK, where a driver is your subclass of `BetaAbstractBrowserToolset20260801`.

**How do I add `cache_control` to the toolset's `tools[]` entry?**
Use the `tool_configs` option, which sets other fields of that entry: `tool_configs={"cache_control": {"type": "ephemeral"}}`. If the option is left out, no such fields are sent. It differs from `configs`, which turns member tools on and off.

**Can my request handler read the URL policy from the toolset?**
No, the toolset does not expose it. Save it in your constructor with `self._policy = options.get("url_policy")`, then call `self._policy(BetaURLContext(), url)` from the handler that intercepts the browser's requests.

**What should the handler do when the policy raises?**
It should abort the request, whatever the exception is. When the refused request was a navigation that a page started, report it as a `BetaNavigationRefused()` state change.

**Why does my async policy block nothing in the handler?**
An async policy refuses nothing until it is awaited, so write `await self._policy(BetaURLContext(), url)`.

**With a hosted browser, what happens to a request that my interception misses?**
It can reach whatever the provider's network can reach. Egress rules and isolation for a hosted browser belong to the provider.

**Do path uploads work on a hosted browser?**
A hosted browser cannot mount your upload roots. You have two ways forward: refuse path uploads and use `document_ids`, or check the paths where the browser runs.